**How to Pick Scopes for Provisioning a Zoom Phone Common Area**

These steps follow the granular OAuth scopes reference in the partner-built Zoom plugin of the anthropics/knowledge-work-plugins repository. Granular scopes are the colon-separated strings that the reference lists beside each Zoom API endpoint. Every scope below is shown with `:admin`, and the reference also lists each one with `:master` in place of that suffix.

1. Create the common area. "Add a common area" is listed with `phone:write:common_area:admin`.
2. Give it phone numbers. "Assign phone numbers to a common area" takes `phone:write:common_area_number:admin`. The reverse operation, "Unassign phone numbers from common area", takes `phone:delete:common_area_number:admin`.
3. Attach calling plans. For "Assign calling plans to a common area", the reference gives `phone:write:common_area_calling_plan:admin`, while "Unassign a calling plan from the common area" is paired with `phone:delete:common_area_calling_plan:admin`.
4. Apply a template if the app does that. "Apply template to common areas" has its own scope, `phone:write:apply_template_to_common_areas:admin`.
5. Handle activation codes. "Generate activation codes for common areas" reuses the scope from step 1, `phone:write:common_area:admin`. Reading the codes back through "List activation codes" needs a different one, `phone:read:list_common_area_activation_codes:admin`.

An app that calls the add, assign, apply, generate and list endpoints above, and never unassigns anything, would work from this set in the `:admin` variant:

```
phone:write:common_area:admin
phone:write:common_area_number:admin
phone:write:common_area_calling_plan:admin
phone:write:apply_template_to_common_areas:admin
phone:read:list_common_area_activation_codes:admin
```

Adding the two unassign endpoints brings in the two `phone:delete:` scopes named in steps 2 and 3.